**When MCP webhook traffic drops but nothing is broken**

Fewer webhook deliveries than usual can mean the server is deliberately slowing them down, with events still occurring and the endpoint still healthy. The MCP Events extension (SEP-3415, Final, created 2026-10-05) lets a server separate this active rate-limiting from a suspension caused by failures. In the response to a subscription refresh, it may flag that deliveries are being delayed and add an integer hint, such as `60000`, for the expected wait before normal delivery resumes. Both optional fields live in `deliveryStatus`: the flag is `throttled` and the hint is `retryAfterMs`.

```json
"throttled": true,
"retryAfterMs": 60000
```